An agent version in Claude Managed Agents is a fixed state of the agent object, which is immutable per version. Updating an agent does not rewrite the existing version: when the update changes something, such as the system prompt, a new version is created. In the PHP SDK the new value can be read from the `version` property of the object that `$client->beta->agents->update()` returns.